**Total beginner question: what kind of Ruby object does `file:` want when I upload something to the Claude API? A path? The contents?**

Several forms work. In the Anthropic Ruby SDK, file upload parameters such as `file:` in `anthropic.files.upload` accept raw contents, a `StringIO`, or a `Pathname`:

```ruby
require "pathname"
anthropic = Anthropic::Client.new

# From a path:
file_metadata = anthropic.files.upload(file: Pathname("/path/to/file"))

# From contents you've read yourself:
file_metadata = anthropic.files.upload(file: File.read("/path/to/file"))

puts(file_metadata.id)
```

For a file on disk, wrap the path in `Pathname(...)`. That's the form to choose when you want the file name sent, want to avoid paging a large file into memory, or both. The call returns file metadata, which includes an `id`.